Instructors generate whole course handbooks in an e-learning tool. They see nothing until the end, a long chapter that stops early is regenerated from scratch, and late revisions in a long conversation are slow to begin.

Three Messages API features match these problems. Message streaming delivers the response incrementally, as server-sent events, while it is generated. Resumable Messages continues a long response from where it stopped, using a resumption token. Message threads send only the new messages on each request, giving long-running agents a faster time to first token, especially in long conversations.

A streaming client should also handle streaming refusals. When streaming classifiers stop a response for a possible policy violation, the stream ends with `stop_reason` set to `"refusal"`, so the tool should check that value before marking a chapter finished.